"Once you have multiple people on your team shipping AI-written code, you have a completely different type of problem," Dexter Horthy said, naming communication, collaboration, tooling and management as its parts. In his view a team in that position must rewire how it builds software. The shift from an individual's mastery of Claude Code to an organizational challenge is a pattern identified by his company, HumanLayer, maker of CodeLayer.